**Q: I'm new to building on Zoom and I use Claude. Is there one place that tells me which events I can get over a Zoom WebSocket and what they look like?**

Yes. The partner-built Zoom plugin, a Claude plugin for planning, building and debugging Zoom integrations, includes a WebSockets event reference. It lives in Anthropic's knowledge-work-plugins GitHub repository at `partner-built/zoom-plugin/skills/websockets/references/events.md`.

That file documents the events available via Zoom WebSockets and says what triggers each one. For the meeting events, such as `meeting.created` and `meeting.participant_joined`, and for the cloud recording events `recording.started` and `recording.stopped`, it also shows a sample JSON payload, so you can see the field names before you write a handler.